Aisha controls a limited security budget at a retail chain that runs a dozen AI agents. Splitting the money evenly seems fair, and a colleague suggests skipping the agents that have never had an incident.

Anthropic's guide "Zero Trust for AI Agents" points away from both ideas. It uses the term blast radius for the potential damage if something goes wrong with an agent, and it says security investment should match this exposure. An agent with administrative access to cloud infrastructure thus warrants far more of Aisha's budget than one with read-only access to a single database. On the colleague's suggestion, the guide's "design for breach" posture means assuming that at some point every agent's blast radius will be tested. Under that assumption, a clean record so far does not exempt an agent from her plan.